**I'd honestly take a best guess over being sent back to the casebook at midnight. Why is Anthropic's law-student case-brief skill set up to admit it isn't sure?**

The case-brief skill in anthropics/claude-for-legal reasons that a guess can do more damage than a gap. Case briefs state holdings, rules and reasoning, and when those are wrong, your outline becomes a false map. In the skill's words, "A brief built on my guess and your good faith is worse than no brief." For that reason it tells Claude to err toward "I'm not sure — read it yourself" instead of inventing something to fill the space.